Server logs at a brewery's distribution portal puzzle a developer. The stored login supplies a custom key header, and Claude was also told to send its own `Authorization` header, yet only the custom header arrives.

Claude Tag does this deliberately. When Claude's request matches a Bundle credential of type `bearer`, `basic`, `gcp_service_account_key` or `oauth2_jwt_bearer`, Claude Tag removes any `Authorization` header that Claude sent. The removal happens even if the credential uses another header, as this one does.

Since a `bearer` credential holds a list of headers, the portal's two values can both live in its `auth`:

```json
{
  "type": "bearer",
  "headers": [
    {"name": "X-Portal-Key", "value": "YOUR_KEY"},
    {"name": "Authorization", "value": "Bearer YOUR_TOKEN"}
  ]
}
```

The credential is updated through the Claude Tag API, a beta available only to Claude Enterprise organizations.